To see cost in US dollars over a date range, split by dimension, a caller of the Claude API uses the beta organization analytics endpoint named "Get Cost By Dimension". The request uses the GET method on the path shown here:

```
GET /v1/organizations/analytics/cost
```

This endpoint sits under the organization analytics paths, and its status is beta.